# Change request: extend a live OAuth app to cover our connector

**Goal.** Prepare an OAuth app in the Claude Console so that new users can sign up with Claude while adding our connector. Signing in with Claude is a beta feature.

**App selected.** We own two apps: one behind our product's existing Claude sign-in, and a separate one for Linked billing. The sign-in app is the one to open, regardless of the Linked billing app. A product without Claude sign-in would create a new confidential client instead.

**Change 1: redirect URI.** None of the registered URIs points to our authorization server. We add one on the **Settings** tab and click **Save changes**. If a registered URI already pointed there, this step would drop out.
*Risk:* the app is live, so a new redirect URI can start a review, and a review can limit sign-in to test users.

**Change 2: client authentication.** The app is a confidential client, so our authorization server must be able to authenticate as the app. Options include a client secret or client assertions from AWS, Google Cloud, or Kubernetes. We update the app's client authentication so that it accepts the authorization server as well.

**Change 3: Who can link.** This setting, also on the **Settings** tab, currently reads **Limited to your organization**. Going ahead means opening the app to other people.
*Risk:* members who aren't test users can be blocked from signing in until Anthropic approves the app. With **Test users only**, the step would be to add our test users.

**Scheduling.** Tell support about both risks before the changes are saved.